To keep Claude's analysis of a document tied to its exact wording, put the text inside XML tags such as `<policy>` and give two ordered instructions. Step 1 has Claude pull the exact quotes most relevant to the question, and state "No relevant quotes found." if it finds none. Step 2 has Claude analyze using those quotes, refer to them by number, and rely on nothing else, as in this line:

```text
Only base your analysis on the extracted quotes.
```

This two-step structure applies direct-quote grounding, a technique for reducing Claude's hallucinations (factually wrong or context-inconsistent text).